**Q: FlyBest Hotels plugin for Claude: it only shows public hotel prices, right?**

No. According to its listing in the Claude marketplace, the FlyBest Hotels — AI Travel Booking plugin compares two kinds of live pricing at luxury hotels: public rates and travel advisor rates. The listing says the comparison comes with totals and cancellation terms. It also shows what the listing calls Advisor Exclusive Benefits, and the two examples given are breakfast for two and a hotel credit. The plugin is for searching and booking hotels for a trip, and its listing states that it is free to use.